**I modelled Claude Managed Agents sessions as one-way jobs: start, run, finish. Is that state machine right?**

Not quite, because the middle of the lifecycle loops. A Claude Managed Agents session has four statuses:

```
rescheduling -> running <-> idle -> terminated
```

The two-way arrow is what your model lacks. While `running`, the agent is actively doing work. When it is done, the session returns to `idle`, and a new event moves it from `idle` to `running` again. A session in which you send several follow-up messages can therefore alternate between those two statuses. At the edges, `rescheduling` means that the session is being (re)scheduled after a retryable error, and `terminated` is the irreversible end, reached either on completion or through an unrecoverable error.